Dependency upgrades at a craft brewery's software vendor happen only twice a year. The Go service that writes tasting notes needs to move to Claude Sonnet 5.6 now, yet the installed Claude library has no predefined name for that model, and the developer fears waiting for the next upgrade window.

No upgrade is required to select it. In the Claude API Go SDK, a model's string id works for every model on every SDK version, including releases that have no typed `anthropic.ModelClaude*` constant for it. Those constants are predefined model names, and they lag model launches. The change is one field in `anthropic.MessageNewParams`:

```go
Model: "claude-sonnet-5-6",
```

If the team later prefers a typed constant for this or another current model, it should check the SDK release notes first instead of assuming that the constant exists.